A Java service that summarizes podcast transcripts already runs on Google Cloud, and its developer wants it to call Claude through the offering that Google manages. For Claude Models on Google Cloud (Google managed), the Anthropic Java SDK ships the `com.anthropic:anthropic-java-vertex` dependency, installed next to `anthropic-java` at the same version. It provides `VertexBackend`, the platform-specific backend object that the client accepts through `.backend()`.

There are two ways to create one: `VertexBackend.builder()` and `VertexBackend.fromEnv()`. The second suits a service configured through its environment. It reads the variables `CLOUD_ML_REGION` and `ANTHROPIC_VERTEX_PROJECT_ID`, and it uses Application Default Credentials.

```java
AnthropicClient client = AnthropicOkHttpClient.builder()
    .backend(VertexBackend.fromEnv())
    .build();
```

The Anthropic managed offering on Google Cloud has a different dependency and a different backend class, so `VertexBackend` belongs to the Google managed one.